**`platformOverrides` for a headers helper path**

`platformOverrides` lets one `managedMcpServers` entry in Claude Desktop on 3P serve Windows devices alongside macOS or Linux devices. The Windows path of the headers helper, the executable that prints request headers, stays in `headersHelper`, with each backslash doubled in JSON. The other paths go under `platformOverrides`, where `darwin` means macOS.

```json
{
  "name": "ticketing",
  "transport": "http",
  "url": "https://tickets.example.corp/mcp",
  "headersHelper": "C:\\Program Files\\Corp\\corp-sso-token.exe",
  "platformOverrides": {
    "darwin": { "headersHelper": "/opt/corp/bin/corp-sso-token" },
    "linux": { "headersHelper": "/opt/corp/bin/corp-sso-token" }
  }
}
```